**Q: I'm new to the Claude Compliance API. I sent an artifact invite to a freelancer. How can I tell from the feed that they actually accepted it, and who they are?**

Look for `claude_artifact_invite_accepted` in the results of `GET /v1/compliance/activities`. It means that a person outside your organization signed in with a verified account, accepted an invitation to an artifact, and is now able to open it. The `invitee_user_id` field identifies the person who accepted. The activity lands in the artifact owner's organization.

```
GET /v1/compliance/activities?activity_types[]=claude_artifact_invite_accepted
```

Sending the invitation is a different event, `claude_artifact_invite_created`, so don't read that one as proof that the freelancer accepted.